The `metadata` field follows merge rules when you update a Claude Platform user profile with `POST /v1/user_profiles/{id}`. Each key is handled separately. Send a key with a value and it overwrites the stored value. Send it with an empty string and the key is deleted. Leave it out and it stays as it is. This body removes `trial_cohort` and keeps every other key:

```json
{
  "metadata": {"trial_cohort": ""}
}
```